**lookup_building_code and search_building_code as tool runner tools**

`lookup_building_code` and `search_building_code` are example functions that already exist in the codebase of a compliance review application. An agent built on the Claude SDK's tool runner, the beta feature that manages the tool use loop, exposes them as thin wrappers, each with its own Zod schema in TypeScript. With those tools, the agent cites specific building code sections in every finding it writes. One wrapper could look like this:

```typescript
import { betaZodTool } from "@anthropic-ai/sdk/helpers/beta/zod";
import { z } from "zod";

const lookupTool = betaZodTool({
  name: "lookup_building_code",
  description: "Look up a specific building code section by its identifier. Returns the full text of that code section.",
  inputSchema: z.object({
    section: z.string().describe("The building code section to look up"),
  }),
  run: async ({ section }) => lookup_building_code(section),
});
```